**Q: Some files in my project are symlinks. My understanding is that Claude Code's `/rewind` just follows the link and restores or deletes whatever is on the other end. Correct?**

That stopped being the case in Claude Code 2.1.216. That release changed `/rewind` so that it no longer restores or deletes files through symlinks or hard links at tracked paths. Both kinds of link are covered, and so are both operations, restoring and deleting. The command also reports how many paths it skipped, so after a rewind you can see the number of linked paths that were left alone.